**Q: I work on data infrastructure. Am I right that Power Digital runs Claude on client data where it sits in Snowflake?**

Yes. Power Digital, the marketing agency behind the Nova platform, uses Snowflake Cortex AI to run models like Claude directly on its clients' data, within the existing governance framework. Snowflake also lets the agency set up a secure data environment for each client quickly. Anthropic described this arrangement in its September 23, 2026 article on Claude Marketplace, which covers how Power Digital expanded its Snowflake commitment using its Anthropic commitment. The per-client environments hold the data, and Cortex AI is the Snowflake piece that runs the models against it.